Reviewers of finished work may start with the same open questions, or unknowns, as its author did, and experts may want evidence that the unknowns and common failure points they would have foreseen were handled. Anthropic's Thariq Shihipar holds that the right artifacts accelerate understanding for the first group and approval from the second. In "A field guide to Claude Fable 5: Finding your unknowns" (July 6, 2026), he recommends making them after implementation to win buy-in, under the name pitches and explainers.